**Does Anthropic ever quietly retrain or tweak a Claude model and keep the old name on it?**

No. Anthropic leaves both the weights and the configuration of an existing Claude model ID unchanged, and an updated version is released under a new model ID. An app that requests `claude-opus-4-7` keeps getting that snapshot, and moving to `claude-opus-4-8` means changing the ID in your requests.

This holds for model IDs, not for Claude API aliases such as `claude-haiku-4-5`, which point to the most recent dated snapshot for their minor version. Separately, serving infrastructure such as the request router, safety classifiers and sampling logic can change over time and occasionally cause minor behavioral differences on an unchanged ID.